**I altered RoleDigest when deploying my Enterprise Frontier Safeguards S3 storage with CloudFormation, and the verify role check fails. Oddly, the stack that deployed is older than my first deploy for this bucket. Should I just delete it?**

Don't delete it. For EFS customer-owned storage (in beta), the next step depends on `BucketName` on the stack's **Outputs** tab in the AWS CloudFormation console. When that output names a different bucket, leave the stack untouched and run the command from the Claude Console's **Connect storage** dialog for the bucket you are setting up. When the output names this bucket, your deploy modified a stack that belonged to another bucket. Stop running commands in that case, and contact your Anthropic account team immediately.